Halfway through a chat about declining class attendance, a yoga studio manager named Aiko notices her mistake. She uploaded the original member list, with names and phone numbers, instead of the cleaned copy she had prepared.

Claude Academy's AI Fluency for Small Businesses course has direct advice for when something goes wrong while sharing business data with an AI tool: act fast. It names two actions, which are to delete the conversation and to request data deletion.

Aiko does both right away rather than finishing her analysis first. She deletes the conversation that contains the file, and she requests deletion of the data she shared. When she returns to the attendance question, she uses the cleaned copy, in which names are replaced with placeholders such as "Customer A" and contact information is deleted entirely.